**Q: We only have a revision 1 routing and the customer wants revision 2. claude-for-manufacturing can price off the old routing as a close approximation, I take it?**

It cannot. Under the plugin's consolidated dataset contract, a routing whose `routing_mismatch` is `revision_mismatch` is not a basis for the revision being quoted. It may be shown as superseded, but it is never priced from. The contract's example is a revision 1 routing quoted against revision 2:

```
Fairview,manual,erp_routings.csv:3,2025-11-12T00:00:00-05:00,matched,4,
PN-4471-B,PN-4471-B,1,20,HAAS-VF4-02,HAAS-VF4-02,CELL-B,1.25,7.00,min,
"routing in min, actuals in h - not converted",revision_mismatch
```

The quoted text in that row is its `time_unit_flag`. When that flag is set, or `run_time_unit` is `undeclared`, the value is reported in its original unit and is not used for any comparison or hours figure until the plant says what the unit is.